**Requests that fire PreModelSwitch**

PreModelSwitch hooks, which require Claude Code v2.1.251 or later, run before a requested model change is applied. Claude Code runs them for these requests:

- `/model <name>` and the `/model` picker
- the model picker opened with `Option+P` or `Alt+P`
- the Model setting in `/config`
- turning on fast mode, when doing so changes the session's model
- a `set_model` request, or a model change inside an `apply_flag_settings` request, sent by an Agent SDK host or Remote Control